**Q: I'm pretty new to this and mostly interested in agents. What can I actually build with on the Claude Platform on AWS?**

Customers of the Claude Platform on AWS can deploy agents at scale with Claude Managed Agents. They can also build with tools that Anthropic names as code execution, skills and the advisor strategy, and Anthropic presents that list as examples, not as the complete set. These were available starting May 11, 2026, the day the Claude Platform on AWS became generally available. Customers also get the Claude Console, Anthropic's development environment for building and testing with Claude, which includes management for agents and skills.